Lena, a data engineer, connected her team's internal MCP server to Claude Code, but the skills it offers never appear. She tried flipping a value in her own Windows registry hive, with no result.

The managed setting involved is `disableDirectMcpSkills`. A `true` in any admin source turns off skills from MCP servers other than claude.ai connectors. Admin sources are, in rank order, remote settings, MDM or OS-level policies, and managed settings files. Claude Code ignores a `false` in the user-writable HKCU registry, which explains why her edit did nothing.

To turn these skills on, her administrator sets the key to `false` in the highest-ranked admin source the organization uses:

```json
{
  "disableDirectMcpSkills": false
}
```

Lena should also check her version, because skills from MCP servers require Claude Code v2.1.331 or later.